**Get, Update and Archive Federation Rule (Claude API)**

Get Federation Rule, Update Federation Rule and Archive Federation Rule are the Claude API operations for one rule, selected by the `federation_rule_id` path parameter. Get retrieves the rule, Update changes it, and Archive archives it:

```
GET  /v1/organizations/federation_rules/{federation_rule_id}
POST /v1/organizations/federation_rules/{federation_rule_id}
POST /v1/organizations/federation_rules/{federation_rule_id}/archive
```

The credential for all three is an OAuth access token with the `org:admin` scope; Admin API keys are not accepted.